**Q: I read one resource from my MCP server in Python and expected a string, but I got an object holding a list. Do I have to loop over it?**

Usually not. When a Model Context Protocol (MCP) client reads a resource, meaning data that the server exposes under a URI, the server's response contains a `contents` list. You typically need only the first element:

```python
result = await self.session().read_resource(AnyUrl(uri))
resource = result.contents[0]
```

That first element holds the actual resource data along with metadata such as the MIME type. It is still an object and not a bare string. For text content, the data is in `resource.text`, and `resource.mimeType` tells you how to parse it. `AnyUrl` in this code comes from `pydantic`.